**Our ops metrics live on a web page. Do I have to copy the numbers into Cowork by hand for Claude to use them?**

You don't. Install Claude in Chrome, which lets Cowork read from browser tabs, and add it as a connector in Cowork. With that in place, Claude opens your dashboard in a new browser tab and reads the page directly. It pulls the metrics and their context alongside data from your other connectors, such as Slack and Notion. Put the dashboard's URL in your prompt, for example "visit my team dashboard: https://metrics.acme-corp.com/ops-team", so Claude knows which page to open.